An analyst at a regional transit agency receives ridership reports as PDFs and needs both the written commentary and the grids of figures out of them. In the quick reference table of the `pdf` skill from the research-agent demo in anthropics/claude-agent-sdk-demos, one Python library covers both needs: pdfplumber is named the best tool for extracting text and the best tool for extracting tables. Text comes from `page.extract_text()`, and tables come from `page.extract_tables()`.

```python
import pdfplumber

with pdfplumber.open("document.pdf") as pdf:
    for page in pdf.pages:
        print(page.extract_text())
        for table in page.extract_tables():
            for row in table:
                print(row)
```

Both methods are called on a page object, so the analyst opens the file once with `pdfplumber.open`, loops over `pdf.pages`, and collects the prose and the table rows from each page in the same pass.